Airtree, a venture capital firm, spent a year exploring various AI and automation tools before adopting Claude Cowork. Partner Jackie Vullinghs said that seats and subscriptions quickly add up, especially when a tool is used for only one step of a workflow rather than end to end. The firm did not want to retrofit how it works around a new tool, Vullinghs said, and Cowork meets the team where it already is: in Google Docs, Granola and Slack.